The upload form of a community radio station's scheduling assistant rejects every extension that is not on a short hard-coded list. The developer built that filter believing that the agent accepts only certain formats, and volunteers keep complaining when `.ini` and `.log` files bounce.

Claude Managed Agents (beta) imposes no such allowlist. The agent can work with any file type. Source code, data files, documents, archives and binary files are named as examples, and the set is not exhaustive. The filter can go, and an unlisted format follows the usual route in the Python SDK on the Claude API:

```python
file = client.files.upload(file=Path("playout.ini"))
resource = client.beta.sessions.resources.add(
    session.id,
    type="file",
    file_id=file.id,
)
```

This call adds the file to a running session as a read-only copy. On Amazon Bedrock, sessions get files without the Files API.